**Q: I've built sales collateral for years, and I'm curious how the competitive-brief skill handles the good and bad sides of a rival. What does it want in those two parts of a battlecard?**

The battlecard in Anthropic's marketing plugin skill competitive-brief heads the first part "Strengths (Be Honest)". It should cover where the competitor genuinely competes well, what customers like about it according to reviews, and the features or capabilities where it leads. The Weaknesses part has four items: consistent customer complaints drawn from reviews, technical limitations, gaps in the competitor's offering, and areas where customers report dissatisfaction. Customer reviews therefore feed both parts of this one-page sales and marketing reference, supplying what people like on one side and their recurring complaints on the other.